A QA engineer at an online bookstore asked how she could know a merge had not broken a flow that no test exercised.

Anthropic's single-agent-loop skill (single-agent-loop-kit) requires, before any merge, fold or tool conversion, an eval task for every production chain that includes the agents being changed. A chain is a set of agents that run together. The task must grade the end of the chain. `scripts/chain_coverage.py` checks that tasks exist, and Claude checks the grading by reading each task. A chain with no task has no way round it.

Other expected breaks (a lost rule, a shortcut, a wrong pick, an unwanted write) are mapped separately. A gap there is the person's call. Claude recommends adding the task first. If they proceed without it, the gap goes in `change.md`, and the check-in says the result says nothing about that break.